A stage lighting rental company is retiring its older model settings and keeping only names outside the 4.x generation. Its agent checks fixture and vendor records, reasoning after each one, and the developer must fill a config file with valid choices.

The matching feature on the Claude API is thinking across tool calls, in which Claude thinks again after every tool result. Anthropic's tutorial on it supports several 4.x models plus these fourteen:

- Haiku: `claude-haiku-5-5`
- Sonnet: `claude-sonnet-5-6`, `claude-sonnet-5-5`, `claude-sonnet-5`
- Opus: `claude-opus-5-6`, `claude-opus-5-5`, `claude-opus-5`
- Mythos: `claude-mythos-5-2`, `claude-mythos-5-1`, `claude-mythos-5`, `claude-mythos-preview`
- Fable: `claude-fable-5-2`, `claude-fable-5-1`, `claude-fable-5`

The chosen ID goes in the `model` argument of `client.messages.create` in Python. The tutorial's own code uses `claude-opus-5-6`, a reasonable first entry when following it step by step.